Before a worker starts in your own sandbox image for a self-hosted Claude Managed Agents server, the session's repositories have to be cloned, and its tools have to be directed to the egress gateway when the server has one. The release archive ships a script for each job. Cloning is handled by `image-build/with-repositories.sh` and gateway setup by `image-build/with-egress.sh`. Install them as executable files at `/usr/local/bin/cma-with-repositories` and `/usr/local/bin/cma-with-egress`, respectively.